An architect moves between three projects in a day and often cannot remember whether he left a timer going before lunch. His hours live in Toggl Track, and he wonders whether Claude has anything that handles a question like "what is running right now?"

The Toggl Time Tracker plugin for Claude is meant for such requests. Under "What's included", its marketplace page lists a single item, a skill named "toggl". The skill's description opens with "Track time and pull reports from Toggl Track." It then says when the skill applies: whenever the user wants to start a timer, stop a timer, log time, check what's running or see time reports.

His question matches "check what's running" directly. Stopping the forgotten timer and starting one for the afternoon's project are also requests that the toggl description names.